Yesterday Priya, a dog walker, had Claude for iOS make a checklist widget for her daily route. Today she still opens the app to see it and wants it next to her other icons. Custom widgets like hers are in beta on the Pro, Max, and Ultra plans and need iOS 26.4 or iPadOS 26.4 or later and the latest Claude app.

To place it on an iPhone or iPad Home Screen:

1. Open the Claude app once so the device gets the widget.
2. Touch and hold the Home Screen, then tap "Edit."
3. Tap "Add Widget."
4. Choose Claude, then swipe to Widgets in the wanted size.
5. Tap "Add Widget," which opens a sheet.
6. Tap "Choose," then tap the checklist widget.
7. Tap outside the sheet to close it.

A small widget can also show in StandBy, CarPlay, and on an iPad Lock Screen.